Two colleagues on a QA team give Claude Code the same URL. On one laptop a separate agent reads the page. On the other, Claude fetches it directly. They assume one installation is broken.

Both are working as designed. The separate agent is the `web-fetch` subagent, Claude Code's built-in reader of web pages. A session can use it when the user is signed in with a claude.ai account and runs Claude Code v2.1.287 or later. The second laptop turns out to have an older version.

Without the subagent, pages still get read. Claude calls the WebFetch tool itself, and the model that Claude Code uses for background tasks reads the page. To match her colleague, the second tester updates to v2.1.287 or later and signs in with her claude.ai account. Some setups, such as Amazon Bedrock, keep the subagent off regardless.